**The original project after a move to the new version of Claude projects (beta)**

The original Claude project should be kept after it has a counterpart on the new version of projects (beta), even when the user plans to work only in the new one. Deleting the original permanently deletes its chats. Those chats also disappear from the new project, so removing the original loses conversation history in both places.